In the Claude Cookbooks `pr_review_crew` recipe, built on the Claude Agent SDK, proof of a bug is decided by code. A fresh session writes the failing tests. The recipe's own code then runs each test twice on both versions, meaning the pull request's code and the code from before it. A rule written in code makes the call on whether the bug is proven.